`baseline` and `v<N>` are the variant directory names that the claude-api skill's full eval report viewer recognizes. A directory with any other name is skipped silently. The report header shows a variant count, so it is the place to catch this: after running the baseline plus one variant, a header reading "1 variant" means a directory was misnamed. Renaming it and rebuilding the report fixes the count.